With an afternoon left before a demo, a developer at a moving company wants the shortest possible route to email warnings for her crew-dispatch agents. She asks which lines she truly has to write.

Three, on a self-hosted Claude Managed Agents server: `mail.host` names the SMTP server, `mail.from` is the sender, and `mail.recipients` lists who gets the risk detection alerts.

```yaml
mail:
  host: smtp.example.com
  from: cma-server@example.com
  recipients:
    - alerts@example.com
```

They have to go into the settings file together. Once any `mail` value other than `mail.password` is present, a missing member of the trio prevents startup, so a file holding only `host` and `port` leaves her with no running server.

This small block suits an SMTP server that needs no sign-in. One that does also needs `mail.username` and `CMA_MAIL__PASSWORD`. Alerts carry no link unless she adds `console.url`.